**Briefing: Adobe Customer Journey Analytics in the Claude marketplace**

The Claude marketplace carries a listing for Adobe Customer Journey Analytics at claude.com/marketplace/plugins/adobe-cja. The plugin gives users access to their Adobe Customer Journey Analytics data directly in Claude. Its tagline reads: "Run reports using your metrics, dimensions, and segments." The page has an "Add to Claude" button.

The listing describes two kinds of use. The first is programmatic. According to the listing, users can query metrics, dimensions and segments programmatically in order to bring cross-channel journey data from Adobe Customer Journey Analytics into their AI agents, workflows and applications. The listing adds that users can "build analysis pipelines that match your own methodology."

The second kind of use is conversational. The listing says that users can pull metric data, create and manage segments and calculated metrics, and get instant answers directly in the conversation with Claude. By that description the plugin covers more than retrieval, since segments and calculated metrics can also be created and managed.

Twenty-four tools appear on the listing. Each tool name starts with one of six prefixes: `describe_`, `find_`, `run_`, `search_`, `list_` or `upsert_`. The `find_` group is the largest, with eight tools, and the `describe_` group follows with seven. The `run_` and `search_` prefixes each belong to a single tool.